The mcp-builder skill in Anthropic's anthropics/skills repository divides the creation of a high-quality MCP (Model Context Protocol) server into four main phases. Phase 1 is called Deep Research and Planning, and it contains four numbered steps: 1.1 Understand Modern MCP Design, 1.2 Study MCP Protocol Documentation, 1.3 Study Framework Documentation, and 1.4 Plan Your Implementation. Phase 2, Implementation, follows once these steps are done.